Mid-Ohio Food Collective's engineers tried several AI tools, and over the six months before Anthropic's case study most of the organization settled on Claude. The deciding moment was a state-rules problem in FreshTrak, the Food Collective's pantry software. Given the full FreshTrak codebase and a new state's regulations, Claude Code produced a working, tested implementation that respected how the platform was already built.